**Q: Suppose I've just added Jetpost to Claude. What would I actually type to get started?**

Ordinary requests are what the Jetpost listing in the Claude marketplace suggests. Under "Try asking Claude," its example prompts include these three:

- "Send this plan to my team on Jetpost."
- "Save what we decided today so I can pick it up in ChatGPT."
- "What did my team say about the launch note?"

The first sends work to teammates, the second stores decisions for use in another assistant, and the third asks about the team's responses to a note. A fourth example covers email: "Email this summary to sarah@company.com."